Stored credentials of a Claude Enterprise MCP tunnel are deleted on every install so that a new install doesn't use the certificate authority (CA) again. On Docker Compose, delete the `data/` directory by its full path, which protects other directories with that name:

```bash
sudo rm -r /path/to/mcp-tunnel/data
```

Backups of these credentials are deleted as well, at the point when no install uses the CA.